A dental supply wholesaler wants Claude in Slack to stop reaching a former partner's site. The developer edits the existing entry for that domain so that it blocks access, expecting the edit to pass because plugin removals do. It's refused with the error that adds receive.

The entry is a domain entry in a Claude Tag Bundle, and the wholesaler's Claude organization has restricted changes, meaning it can't add to Bundles. For these organizations, the Claude Tag API (beta, Claude Enterprise only) treats updating a credential or domain entry like adding one, even if the update narrows or blocks access. An organization storing data outside the US would get `503` on every try, for example.

Deleting the entry is different: the restrictions don't prevent it, although an organization that uses a customer-managed encryption key (CMEK) can get a `403`. The developer might be unable to add a deleted entry back.